**The `stopped` result of a workflow run**

A workflow run, the execution of an agent-written multi-agent program in Claude Managed Agents (beta), can end with this `result` on `workflow_run.status_ended`:

```json
{"type": "stopped"}
```

It means that the agent stopped the run or that the session was archived. The event doesn't say which of the two happened. Client code shouldn't treat these as the only possible causes of a `stopped` result.